**Q: Newbie question. To move off an MCP tunnel marked "This is a beta tunnel," do I bump the chart version in our existing install?**

Never change that install's chart. If you deploy through Argo CD or `helm template`, nothing stops chart 3 from replacing the old install, and this kind of Claude Enterprise tunnel can't be upgraded in place.

Build a second install beside the old one. For the new install only, use the name `mcp-tunnel-3` in place of `mcp-tunnel` in every step and command, and keep its files in a directory of their own. Follow the Helm setup or the Docker Compose setup up to and including the test tool call.